**What happens at exit if I only define WorktreeCreate and skip WorktreeRemove?**

Claude Code falls back to git. When the worktree is removed as you exit the session, or when Claude calls the `ExitWorktree` tool, Claude Code takes the path your `WorktreeCreate` hook returned and removes it the way `git worktree remove --force` would.

The result depends on whether git knows the directory. A worktree that git recognizes is gone afterward. One that git doesn't recognize, for instance a working copy your hook made with a non-git version control system such as Perforce, remains on disk. This fallback covers exit and `ExitWorktree` removals; when `claude remote-control` cleans up without a `WorktreeRemove` hook, the worktree is kept.